A build engineer saves Claude Code's machine-readable output to log files and compares them as raw text. After an upgrade, some strings contain backslash sequences where invisible characters used to be, and he worries that the data itself has changed.

It hasn't. Claude Code 2.1.311 changed `--output-format json` and `stream-json` output to write DEL, C1 control characters and Unicode format characters inside strings as `\uXXXX` escapes. Only the raw text differs; parsed values are unchanged. A script that parses the JSON gets the same strings as before, while his raw text comparison shows the escapes. Comparing parsed values instead of raw bytes removes the differences he saw.